**Expired sign-offs and conversation cleanup**

An online language-tutoring company has a custom conversation retention period in its claude.ai organization. One of its developers also has a security sign-off whose end date is next week. He expects that one of the two clocks will erase the record and his written answer.

Neither one does. His sign-off is an attestation on the Security posture page in claude.ai, stored as fields (such as the control, value, and dates) and a comment (the written answer).

| Event | Fields | Comment |
| --- | --- | --- |
| The attestation reaches its end date or ends automatically | Kept | Kept |
| The custom conversation retention period passes | Kept | Kept |

Anthropic stores both parts until someone clears the attestation or Anthropic deletes them along with the organization. If he wants the record gone, clearing it is the step to take.